**Q: Why does Datadog call Temper a "machine tool"? I don't come from manufacturing, so the metaphor is lost on me.**

Machine tools are the jigs, fixtures, gauges and mills used in manufacturing. They produce precise, repeatable parts that get assembled into larger machines such as engines and aircraft, and they made parts composable, inspectable and replaceable. Sesh Nalla, Datadog's VP of engineering, describes Temper as Datadog's attempt at a universal machine tool for agentic systems. By that he means the smallest kernel required for agents to build what they need safely and precisely. In a July 2026 claude.com article, he argued that agents building and operating large parts of Datadog's mission-critical systems and databases "need the equivalent of this machine tool concept."